**Pointing to a Cloud Storage bucket in Google-managed data controls**

Two pieces of information name a Cloud Storage bucket in the beta Google-managed data controls of the Claude API. One is the decimal number of the Google Cloud project holding the bucket, carried as a string in `project_number`. The other is the name the bucket has in Cloud Storage, carried as a string in `bucket_name`. Together they make up the object type called `BetaGoogleManagedBucketReference`.